C# code that calls `claude-sonnet-5-5`, `claude-sonnet-5-6`, `claude-opus-5`, `claude-opus-5-5`, `claude-opus-5-6`, `claude-fable-5-1` or `claude-fable-5-2` should, by default, let the server hand an eligible refused request to a fallback model. On the Claude API and Claude Models on Google Cloud (Anthropic managed), this is server-side refusal fallback, a beta feature. With the Anthropic C# SDK, the request goes through `client.Beta.Messages` and sets two properties, the beta name and the API's `"default"` form of `Fallbacks`:

```csharp
Betas = ["server-side-fallback-2026-07-01"],
Fallbacks = new Default(),
```